**Revocation and capacity: the two constraints behind multi-install credentials in Claude Enterprise MCP tunnels**

A single MCP tunnel in Claude Enterprise can be served from several clusters or hosts, each running an install of the tunnel stack. Operators do this so that the tunnel keeps serving when one cluster or host stops, or to move the tunnel by adding an install and then removing the old one. Two credentials have to be planned across the installs, and a different constraint governs each.

*Revocation* governs connect tokens. An Owner revokes tokens by name on the tunnel's page, for example when an install is removed. If every cluster or host holds a token that no other install uses, the revocation leaves the rest connected. Issuing a distinct connect token to each install is therefore the recommended practice.

*Capacity* governs certificate authorities (CAs). The ceiling is two CAs per tunnel, and each install that has a setup token counts one CA against it. Part of that allowance has to stay unused if a CA is ever to be replaced.

The two constraints lead to opposite advice. Connect tokens are kept apart, one for each install, so that revoking one doesn't disconnect the others. The CA is held in common: clusters share your own CA, so that a replacement still fits within the limit of two.

Docker Compose hosts already share a CA through their setup procedure. The first host is the one that was set up first, and an added host uses that host's server certificate and CA. Setup isn't run on an added host, and renewal isn't scheduled there.